Two game studios are merging, and each runs a quest-writing assistant on Claude. One calls it through Amazon Bedrock and the other through Microsoft Foundry. The engineers want writers to resume saved threads in either system, reasoning included, and wonder whether those entries need converting.

The platform change needs no conversion. Each thinking block carries a `signature`, the encrypted full thinking that the API uses to verify the block and restore its reasoning, and signatures work across platforms.

The account is the thing to check. Thinking blocks from some models work only in the account that produced them or in a linked account. Since the studios use separate accounts, the team should look up under preserved thinking whether their model has this limit, and whether the accounts are linked, before relying on carried-over reasoning. Saved blocks should move over unchanged.